**`agent.custom_tool_use` with `"ask"`: confirm it, never execute it**

`agent.custom_tool_use` events whose `evaluated_permission` is `"ask"` are paused custom tool calls in Claude Managed Agents. When the Python session tool runner (`client.beta.sessions.events.tool_runner`) is active, the developer's event loop treats them like paused `agent.tool_use` and `agent.mcp_tool_use` events and sends the `user.tool_confirmation` itself, since the runner sends no confirmations. The loop stops there. Running the tool belongs to the runner.

```python
TOOL_EVENTS = ("agent.tool_use", "agent.mcp_tool_use", "agent.custom_tool_use")

def needs_confirmation(event) -> bool:
    return event.type in TOOL_EVENTS and event.evaluated_permission == "ask"
```